**Q: I ran the cookbook's scheduled repository reviewer notebook and got `RESUME-LINK-BROKEN` followed by `REVIEW-CYCLE-COMPLETE`. Isn't that contradictory? Did it crash or not?**

It didn't crash. In this Claude Agent SDK (Python) notebook, `RESUME-LINK-BROKEN` reports a failed continuity check between the first review and the resumed follow-up, and by design it prints on a completed run. That run still closes with its `REVIEW-CYCLE-COMPLETE` line.

Any one of three conditions triggers the marker: the two runs' session ids differ, the follow-up did not echo the first review's id, or run 1 had findings and the follow-up recalled none of them.

```python
if second.session_id != first.session_id or not echoed or (prior_ids and not matched):
```

In that check, `echoed` is whether the prior review id came back, `prior_ids` holds run 1's finding ids, and `matched` holds the ones recalled.